**Q: So if I pre-check an option in an html-plan decision, that's read as my recommendation?**

That's right. In a `doc-ask` block, html-plan's form for a decision, the `checked` option is the plan author's recommendation and gets a "suggested" tag. Because of that, a reader who responds with "I changed nothing" has given a full answer. The html-plan skill says never to leave a radio group without a `checked` option.

```html
<label><input type="radio" name="retry" value="3" checked> Yes, 3 times, 5 minutes apart</label>
<label><input type="radio" name="retry" value="no"> No <small>the user presses “Try again”</small></label>
```

In this pair, retrying 3 times is the option shown as suggested.